# Questions and answers: `max_tokens` in a Message Batch

Each request in a Message Batch, created with the Claude API's beta `POST /v1/messages/batches` endpoint, has a `params` object of Messages API parameters. One of them is `max_tokens`.

**What does it set?**
It is the maximum number of tokens to generate before stopping.

**If I set 2,000, will I get 2,000 tokens?**
Not necessarily. The model may stop before it reaches the maximum.

**Is there one highest value that I can use everywhere?**
No. The largest permitted `max_tokens` differs from model to model, so the ceiling depends on the `model` named in the same `params`.

**Can the output ever be larger than the limit?**
Yes, in the usage figures. The limit applies to each call to the requested model. When a request uses server tools, the model can be called more than once, and `usage.output_tokens` can then exceed `max_tokens`. For example, with `max_tokens` at 1,000 and two model calls of 800 tokens each, neither call breaks the limit, yet together they produce 1,600 tokens.

**What is the lowest value?**
The minimum is `0`.

**Why would anyone send zero?**
A request with `max_tokens` of `0` populates the prompt cache and generates no response. It is the setting for a request whose only purpose is to fill the cache.

**Is the value shared by the whole batch?**
It sits inside each request's `params`, so one request can ask for a short answer while another allows a long one.